**A user presses Cancel on a video render**

A video render was started by an async tool call on the Claude API, meaning a call whose work continues while the conversation goes on. The user presses Cancel. The application first has to halt the renderer itself, since nothing written into the conversation will do that. It also has to update `messages` so that Claude learns the call is finished, unless the render's true outcome is still going to be sent. The same pair of tasks applies at process shutdown. The block that closes the call for Claude is a `failed` result.